**Readers and iterators: moving data in and out with the Anthropic Go SDK**

*Uploads.* Any parameter that carries a file in a multipart request has the type `io.Reader`. The SDK turns the reader's contents into a multipart form part and takes that part's metadata from optional methods on the reader. A `Filename()` or `Name()` method supplies the file name, which otherwise stays empty. Files opened with `os.Open()` have `Name()`, and the SDK keeps only what follows the last `/`, so `/path/to/file.json` is sent as `file.json`. A `ContentType()` method supplies the content type; without one, the part is labeled `application/octet-stream`.

The helper `anthropic.File()` lets the caller state both values. Its arguments are the reader, the file name, and the content type, and the reader may be an opened file or a `strings.NewReader(...)`. `client.Files.Upload()` returns file metadata that includes an `ID`.

```go
fileMetadata, err := client.Files.Upload(context.TODO(), anthropic.FileUploadParams{
	File: anthropic.File(file, "custom-name.json", "application/json"),
})
```

*Lists.* List endpoints are paginated, and the SDK offers two levels of access. A `.List()` method, such as `client.Messages.Batches.List()`, retrieves one page as a standard response object. Its items are in `page.Data`, and helpers such as `.GetNextPage()` move forward. A manual loop runs while `page != nil`, assigns `page, err = page.GetNextPage()` on each pass, and examines `err` afterward.

A `.ListAutoPaging()` method hides the page boundaries and requests further pages as needed:

```go
iter := client.Messages.Batches.ListAutoPaging(context.TODO(), anthropic.MessageBatchListParams{
	Limit: anthropic.Int(20),
})
for iter.Next() {
	fmt.Println(iter.Current().ID)
}
if err := iter.Err(); err != nil {
	panic(err.Error())
}
```